Two `jq` filters cover text extraction from a Claude Messages API response saved in `$response`. Both iterate over `content`, which is an array of blocks, and keep the blocks whose `type` is `"text"`. The version wrapped in `first(...)` prints only the first text block, and the unwrapped version prints every text block.

```bash
# First text block only
echo "$response" | jq -r 'first(.content[] | select(.type == "text")).text'

# All text blocks
echo "$response" | jq -r '.content[] | select(.type == "text") | .text'
```